Discord Messages Skills by Automations.app, a plugin in the Claude marketplace, contains 15 skills, and all of them are instruction-only. They draft six kinds of Discord text: channel messages, announcements, replies, forum posts, event reminders and community notices. The plugin has no account connection, and it does not send messages, so its role ends at producing the draft.